**Test plan for a Claude inventory agent that thinks between tool calls**

The system under test follows Anthropic's Python SDK tutorial: `claude-opus-5-6` on the Claude API, adaptive thinking, and one tool, `get_record`, which returns a product or supplier record by ID. The tests inspect what the program sends.

**Test 1: tool definition.** Confirm that the `input_schema` of `get_record` has type `object`, a single string property `id`, and `"required": ["id"]`. The handler reads the value from a `tool_use` block (Claude's request to run the tool) as `block.input["id"]`.

**Test 2: constant settings.** Record every call made by the shared `send()` function. All of them should pass the same `system` prompt, `tools=[get_record]` and `thinking` value, while `messages` gets longer. The prompt asks Claude to reflect on each tool result and plan its next step before it acts.

**Test 3: result shape.** The number of results must equal the number of `tool_use` blocks, and the list must go out as one user message. `RECORDS` is the dictionary of made-up records.

```python
results: list[ToolResultBlockParam] = [
    {
        "type": "tool_result",
        "tool_use_id": block.id,
        "content": RECORDS.get(str(block.input["id"]), "Not found"),
    }
    for block in response.content
    if block.type == "tool_use"
]
messages.append({"role": "user", "content": results})
```

**Test 4: unknown ID.** A lookup for an ID absent from `RECORDS` should produce the content "Not found".

**Test 5: untouched thinking.** Compare the thinking blocks received with those sent in the next request. They must be identical, because the API answers edited or rebuilt blocks with a 400 error.

**Test 6: turn boundaries.** Treat everything from the user's question to the final answer as one assistant turn, not one turn per request. In the tutorial's illustrated run, the question about product MUG-7 spans three requests inside a single turn.